Thinking on Claude Fable 5.2 is adaptive and always on, so it cannot be turned off. Adaptive thinking means the model itself decides how much to think, and a developer steers that decision with the effort parameter. It differs from extended thinking, the manual mode configured with `budget_tokens`, which is a feature of earlier Claude models.